**Add SSH connection in Claude Desktop**

**Add SSH connection** is the item that opens the dialog for registering a remote machine on which Claude Code will run. It is in the environment selector of Claude Desktop's **Code** tab, a control whose tooltip reads **Runs on** or **Environment**. When the item isn't listed, open the **Other machines** submenu first. When the selector itself is hidden, open the folder menu, which is the first control under the prompt box, and then its **Environments** submenu.